**Tax Season Organizer: collecting payments for 1099 prep**

In its year-end 1099 mode, the `tax-season-organizer` skill in Anthropic's small-business plugin tells Claude to query each connected source for all payments made to individuals or businesses for services during the tax year. Payments for goods, refunds and internal transfers are excluded. For the accounting ledger, Claude is to try the live connector first and fall back to a CSV export. QuickBooks may return only category-level totals with no breakdown by payee, and when that happens the user needs to export a Transaction List by Vendor.